**Archive vs. delete in Claude Managed Agents: same options for agents and sessions?**

Archiving is shared, and deleting is not. Both resources archive through a `POST` to an `/archive` subpath, but only sessions have a `DELETE` route:

```
POST   /v1/agents/{agent_id}/archive       ArchiveAgent
POST   /v1/sessions/{session_id}/archive   ArchiveSession
DELETE /v1/sessions/{session_id}           DeleteSession
```

An agent is a saved configuration, and a session is created from one. Take care with ArchiveAgent, which is permanent: the agent turns read-only, existing sessions continue, new sessions cannot reference it, and there is no unarchive. All three routes belong to the Managed Agents beta and require the `anthropic-beta: managed-agents-2026-04-01` header.